"Under-filing is cheap; over-filing loses a customer." That line is the reasoning for showing a business owner any email that doesn't clearly fit a category. Claude is instructed to place such a message in the "Needs you" bucket, which the owner personally reviews for action, and to state openly that it was unsure. The instruction is one of the edge cases in the triage rules of the inbox-manager skill, part of Anthropic's Small Business plugin.